With a demo starting soon, Marcus wonders whether he has time to test his document-answering prototype from question to final reply, and whether he will see any score before the test finishes.

The end-to-end evaluation in the Claude Cookbook guide "Retrieval augmented generation" (July 2, 2024) gives him a reference point. It runs over 100 questions and prints running accuracy along the way. One recorded run, with Claude 3 Haiku generating answers and Claude 3.5 Sonnet judging them, took roughly 6 to 7 seconds per question. After about 6.5 minutes it printed:

```
Processed 60/100 questions. Current Accuracy: 0.8167
```

Marcus should expect different absolute values on current models. A full run takes a while and may hit rate limits depending on his usage tier, and he can skip the full end-to-end evaluation if he wants to conserve tokens.